The **Everywhere** switch on a Claude Tag bundle extends the bundle's host block to more sessions behind Claude Code's self-hosted Agent Proxy. When it is on, sessions outside Slack that use a person's own claude.ai account, such as claude.ai/code sessions or cloud scheduled tasks, get the block. A bundle's block applies only to sessions the bundle covers. To block the Anthropic hosts allowed by default in sessions with or without a bundle, write a request hook and check how it matches hosts.